# Code review: a script that grants a service account a workspace role

A teammate submitted this shell script, which calls the Claude API's Create Service Account Workspace Member endpoint:

```bash
curl https://api.anthropic.com/v1/organizations/workspaces/$WORKSPACE_ID/service_accounts \
    -H 'Content-Type: application/json' \
    -H 'anthropic-version: 2026-10-21' \
    -H "Authorization: Bearer $ANTHROPIC_API_KEY" \
    -d '{
          "service_account_id": "svac_01SDCCSbTxrXDpWc1phhtcfK",
          "workspace_role": "workspace_admin"
        }'
```

**Credential.** The variable name invites a mistake. Whoever runs the script may export an Admin API key, which this endpoint does not accept. Please add a comment saying that the bearer value must be an OAuth access token with the `org:admin` scope.

**Version header.** Sending `anthropic-version: 2026-10-21` is fine. The header is optional on this call.

**Body.** Both parameters are present and named correctly: `service_account_id` holds the tagged ID of the service account being added, and `workspace_role` holds the role to assign in this workspace.

**Overwriting.** The role is hard-coded, and that has a side effect. If this service account is already an explicit member of `$WORKSPACE_ID`, the call replaces its current role with `workspace_admin`. Someone who had since set it to `workspace_user` would see that change undone by a rerun.

**Response.** The script ignores what comes back. A 200 response carries a `ServiceAccountWorkspaceMember` object shaped like this example:

```json
{
  "created_by_actor_id": "created_by_actor_id",
  "implicit": true,
  "service_account_id": "service_account_id",
  "type": "service_account_workspace_member",
  "workspace_id": "workspace_id",
  "workspace_role": "workspace_admin"
}
```

Logging the returned `workspace_id` and `workspace_role` would let the operator compare the result with what was requested.